A warehouse chatbot written in Bash lets Claude look up stock through a function the developer defined. After each reply, the script has to decide whether to run a lookup and go around again. So far it decides by searching Claude's prose for phrases like "let me check".

This cycle is a tool-use loop: Claude responds with a `tool_use` block, and the script sends a result back in a new request. The field to check in such a loop is `stop_reason`, which sits at the top level of a Claude Messages API response. With the JSON from a `curl -s` call to `https://api.anthropic.com/v1/messages` saved in `response`, `jq` reads it:

```bash
stop_reason=$(echo "$response" | jq -r '.stop_reason')
```

The script branches on `$stop_reason` and stops guessing from wording. Because `-r` strips the JSON quotes, the value compares directly as a shell string.